`vector_tool` is the tool that each city's `ReActAgent` uses for specific factual lookups in the Claude Cookbook "Multi-document agents" notebook (Python, LlamaIndex, published March 2, 2024, LLM set to Claude Opus 5.5). It wraps a query engine built from that city's `VectorStoreIndex`. In the recorded run, "Who and when was Houston founded?" went to the Houston agent, which called `vector_tool` to retrieve the founding details.

```python
QueryEngineTool(
    query_engine=vector_query_engine,
    metadata=ToolMetadata(
        name="vector_tool",
        description=(f"Useful for retrieving specific context from {wiki_title}"),
    ),
)
```